**How the /kb-article skill arranges a knowledge base**

The customer-support plugin in Anthropic's knowledge-work-plugins GitHub repository includes a skill called `/kb-article`, which drafts knowledge base (KB) articles from resolved issues or common questions. The skill tells Claude to organize those articles into a category hierarchy that matches how customers think. Its suggested hierarchy looks like this:

```
Getting Started
├── Account setup
├── First-time configuration
└── Quick start guides

Features & How-tos
├── [Feature area 1]
├── [Feature area 2]
└── [Feature area 3]

Integrations
├── [Integration 1]
├── [Integration 2]
└── API reference

Troubleshooting
├── Common errors
├── Performance issues
└── Known issues

Billing & Account
├── Plans and pricing
├── Billing questions
└── Account management
```

Five categories sit at the top: Getting Started, Features & How-tos, Integrations, Troubleshooting, and Billing & Account. Three of them come with fully named subcategories. Getting Started covers Account setup, First-time configuration and Quick start guides. Troubleshooting covers Common errors, Performance issues and Known issues. Billing & Account covers Plans and pricing, Billing questions and Account management.

The other two use bracketed placeholders. Features & How-tos gets one subcategory for each feature area, and Integrations gets one for each integration. The API reference is filed under Integrations too, next to the individual integration entries.

A knowledge base can be restructured after articles are written, and the skill's linking advice accounts for that. Links between articles inside the KB should be relative links, because relative links survive restructuring better than absolute URLs do.